**Recoloring picker highlights, permission borders and memory indicators in Claude Code**

The highlight on the selected item in a Claude Code picker shares its color with autocomplete suggestions, and one custom theme token, `suggestion`, controls both. The border around a permission prompt takes its color from `permission`. Indicators for memory and for `CLAUDE.md` follow the token named `remember`. To change them, list the tokens under `overrides` in a theme file inside `~/.claude/themes/`:

```json
{
  "name": "Bright prompts",
  "overrides": {
    "suggestion": "ansi:cyanBright",
    "permission": "ansi:red",
    "remember": "#50fa7b"
  }
}
```